**How long should my scheduler wait on a Claude batch before it gives up?**

Use 24 hours as the outer bound and expect most runs to be far shorter. The Message Batches API, which processes groups of Messages API requests asynchronously, works through each batch as fast as possible, and most batches complete within 1 hour. That hour is typical rather than guaranteed. You get access to results at the earlier of two moments: when every message in the batch has completed, or when 24 hours have passed. If processing hasn't completed within 24 hours, the batch expires. A scheduler that abandons the job after one hour would therefore drop batches that are still legitimately running.